**The session history says my agent's shell command was interrupted when I paused it (self-hosted Claude Managed Agents). So nothing else ran, right?**

The history doesn't prove that. For commands already running, the sandbox images shipped with the release usually end them at once, or within about 30 seconds if the worker still responds. Other workers can run those commands to completion.

Queued work is a second gap. As long as the agent's status is `pausing`, any worker can begin a queued command or file write, including one that the history marks as interrupted.

In both cases, stop the sandbox yourself, then check whether the last tool calls took effect.